Three weeks into the billing cycle, a shop owner's nightly script for writing product descriptions stops getting responses from Claude. He hasn't changed the code, and chat in the Claude app still works on his Pro plan.

A likely cause is an exhausted monthly Agent SDK credit. His script runs `claude -p`, Claude Code's non-interactive mode, which draws on that credit starting June 15, 2026. When the credit runs out, what happens depends on one setting. If usage credits are enabled, additional Claude Agent SDK usage flows to them at standard API rates. If they aren't enabled, Agent SDK requests stop until the credit refreshes at the start of the next billing cycle. He can enable usage credits to keep the script running at those rates, or wait for his $20 Pro credit to reset.